"Features of Claude" is a module of the Claude Academy course "Claude with Amazon Bedrock". It has six lessons: extended thinking, image support, PDF support, citations, prompt caching and the rules of prompt caching. In the course outline, it comes after Retrieval Augmented Generation and before Model Context Protocol, and a quiz on features of Claude closes it.